Amara administers developer tools for an engineering department. A ticket arrives from a QA engineer: "Claude Code won't let me change the limits on Claude's shell commands, and restarting did nothing."

The ticket concerns Bash sandboxing, which limits where Claude's shell commands can write and which hosts they can reach. The engineer's `/sandbox` command shows `Sandbox settings can't be changed here`. Amara asks him to run `/status` and report the **Setting sources** line, which lists `Enterprise managed settings`.

That entry makes it her job. The error appears because `sandbox.enabled`, `sandbox.autoAllowBashIfSandboxed`, or `sandbox.allowUnsandboxedCommands` is set in managed settings, and an admin needs to change those keys. Amara decides whether the change is appropriate and makes it on the managed side. If the line had listed `Command line arguments`, the engineer could have removed the keys from the `--settings` flag and restarted Claude Code himself.